**Tracking regulation and governing AI use with Claude for Legal**

Following comment periods on notices of proposed rulemaking (NPRMs), watching a regulatory feed, diffing policy and tracking gaps are the tasks Claude for Legal assigns to `regulatory-legal`. Questions about a team's own use of AI have their own plugin. Reviewing vendor AI, analyzing gaps from regulation to policy, assessing impact across the regimes in scope, and sorting an AI use case against the team's registry are features of `ai-governance-legal`.